The progress panel of a fantasy-football newsletter generator knows three states: working, waiting and over. One evening a job reports something else, the panel falls through to a red failure banner, and the editor starts the newsletter again by hand.

The unfamiliar value was `rescheduling`, one of four session statuses in Claude Managed Agents, along with `running`, `idle` and `terminated`. It follows a retryable error and means that the session is ready to be picked up by the orchestration system. The lifecycle leads from `rescheduling` to `running`, the status in which the agent is actively doing work.

The panel should show a neutral "retrying" label for `rescheduling` and keep following the same session. The irreversible, unusable state is `terminated`, reached on completion or on an unrecoverable error. Errors themselves surface as `session.error` events in the stream.